**Python SDK, Claude Tag channel `retrieve`: what arguments go in, and where do the values come out?**

Pass the channel's `slch_` ID (the Claude Tag API's own channel ID) positionally, then `include_inherited=True` as a keyword:

```python
client = anthropic.Anthropic()

channel = client.beta.organization.claude_tag.slack_channels.retrieve(
    "slch_011CZkZmRt4vNq8sHbYw2KdX",
    include_inherited=True,
)

print(channel.settings.instructions)
```

The values that apply in the channel are on `channel.settings`, and the last line prints the applied instructions. The `slch_` ID comes from a lookup by Slack ID. `ANTHROPIC_API_KEY` must hold an Enterprise Admin API key, and `read:claude_tag` is enough scope for an audit. The Claude Tag API is a beta limited to Claude Enterprise organizations.